**launch-your-agent without a golden set**

launch-your-agent, a Claude Code skill for Claude Managed Agents, adapts when a founder lacks a golden set of past cases with known-good results. Given one known-good artifact, it derives the rubric from that artifact. Given real inputs but no right answers, the founder marks each criterion pass or fail by hand on run #1, which sharpens the rubric for run #2. Given nothing real, it synthesizes 2–3 plausible inputs with the founder and flags the first week of real usage as the eval. Sensitive data is used only if the founder is comfortable, as there is no ZDR; otherwise it is hand-redacted or replaced with look-alikes.